**Reading both formulas and values from a spreadsheet model**

Seeing what a model calculates and how it calculates it requires loading the file twice with openpyxl, according to Anthropic's xlsx skill. One load uses the default settings and gives the formulas as strings, without values. The other gives cached values but strips the formulas. Saving that second copy is destructive, because each formula is overwritten for good by a literal. The option that produces the values-only copy is `data_only=True`, passed to `load_workbook`.